**What happens to an agent when external session storage goes down**

An outage of your transcript backend does not interrupt a running agent in the Claude Agent SDK. The Claude Code subprocess records each entry locally first, and the `SessionStore` (the adapter that mirrors transcripts externally) only receives entries afterwards. If `append()` keeps failing through the retries, the query carries on without that batch: the SDK discards it and writes the error to its log. The signal your code sees in the iterator is a message shaped `{ type: "system", subtype: "mirror_error" }`.